`pino({ level: "debug" })` creates a pino logger that can display debug messages from the Anthropic TypeScript SDK. Left at its default level, `"info"`, pino hides them. This is the second of two filters. The first is the SDK's `logLevel` client option, which decides what is sent to a custom logger at all, so both need to allow debug output.

```typescript
import pino from "pino";

const logger = pino({ level: "debug" });

const client = new Anthropic({
  logger: logger.child({ name: "Anthropic" }),
  logLevel: "debug"
});
```